`read:academy` is a new permission for Admin API keys, and it is the starting point for reading Claude Academy enrollments through the Admin API. The organization's primary owner creates an Admin API key with this permission. With that key, an eligible Claude Enterprise organization's software can read enrollment records from the read-only endpoint `GET /v1/organizations/academy/enrollments`.